Two reviewers can examine Claude's actions in Auto mode when Claude Desktop runs on an LLM gateway, and announcements about the February 16, 2027 change give each a short label. The review done by the model provider behind the gateway appears there as "server-side checks". The temporary safety check built into Claude Code, the one being ended, appears as "client-side checks".